**How do I keep the design decisions from a long chat with Claude?**

*We finally nailed our look after lots of back and forth. I don't want to lose that for the next project.*

Ask Claude to write a brand guidelines document from the insights shared throughout the chat. Name what it should capture, for example: "Based on our conversation and the materials you just created, write a comprehensive brand guidelines document that captures: color palette with exact hex codes and usage rules, typography specifications (fonts, sizes, weights, spacing)," followed by your aesthetic principles. The conversation becomes reusable knowledge, and you can provide that document as a reference when you work with Claude in the future.